**`token_refresh_lock_contention`**

`token_refresh_lock_contention` is the error that `TokenBroker` throws in the Zoom plugin's distributed meeting fallback reference when it cannot get the `zoom:s2s-token:refresh` lock and the cache offers no usable token. Before throwing, it sleeps 200 ms and reads the cache again, returning the token only if more than 30 seconds remain.

```ts
if (!gotLock) {
  await sleep(200);
  const retryCached = await this.cache.get('zoom:s2s-token');
  if (retryCached && retryCached.expiresAtMs - Date.now() > 30_000) {
    return retryCached.accessToken;
  }
  throw new Error('token_refresh_lock_contention');
}
```